**`pytest tests/` in the Browser Use Demo**

`pytest tests/` is the command that runs every test of the Browser Use Demo, the Playwright browser automation example for Claude in Anthropic's claude-quickstarts repository. Two added flags turn the run into a coverage run: `--cov=browser_tools_api_demo` names what is measured and `--cov-report=html` asks for an HTML report, which is viewed by opening `htmlcov/index.html`.

```bash
pytest tests/

pytest tests/ --cov=browser_tools_api_demo --cov-report=html
# Open htmlcov/index.html to view coverage report
```